**Questions and answers: status, platforms and data handling of GitHub access in Claude Managed Agents**

*What release stage is the feature in?*
Mounting GitHub repositories and connecting the GitHub MCP server in Claude Managed Agents is in beta, and that holds for every model. Requests need the beta header `managed-agents-2026-04-01`. Beta headers give access to experimental features before they become part of the standard API.

*Where does it run?*
Three platforms carry it, each in beta: Claude Models on Google Cloud (Anthropic managed), Claude Platform on AWS, and the Claude API.

*Does zero data retention (ZDR) apply?*
The feature is not ZDR eligible. One exception exists: self-hosted Managed Agents under Legacy ZDR. The status covers the endpoints `/v1/agents`, `/v1/sessions` and `/v1/environments`.

*How long does a session transcript last?*
A session is a stateful resource, and its transcript remains until the developer deletes it.

*Is GitHub access HIPAA eligible even if other parts of Managed Agents are not?*
No. Managed Agents is not eligible for HIPAA, and the ruling extends to all of its sub-features, so GitHub access is included.

*Can the GitHub credential be replaced without ending the session?*
Yes. After a session has been created, a developer can list the repository resources mounted in it and rotate the authorization token of each one while the session keeps running. The token is the `authorization_token` field of a `github_repository` resource, used to clone the repository and to push to it. Fine-grained personal access tokens with the minimum required permissions are the recommended kind, and tokens with broad access to a GitHub account should be avoided.